**Writing an error handler for seeded session creation. How do I tell "too big" apart from "wrong contents"?**

Branch on the HTTP status. When a Claude Managed Agents session create call carries `initial_events` (events submitted at creation), a 413 means the request body exceeded 32 MB. A 400 comes back in these cases:

- The list contains more than one `user.define_outcome` event.
- A `user.define_outcome` event has no `rubric`.
- The list holds more than 100 file-sourced `document` content blocks.

That last count is a total across every event in the list, so spreading 120 file documents over three messages still returns 400. In all of these cases the whole request is rejected and no session exists afterwards.